While scoring test runs of her lesson-plan skill, Ingrid, a curriculum designer, notices three odd checks. One passes no matter what the agent produces. Another fails even on plans she would gladly hand to a teacher. A third asks about something she can't see in the output at all.

In Agent Skills evals, these checks are assertions, verifiable statements about the output, and grading includes reviewing the assertions themselves, not only the results. Three problems are worth noticing:

- **Too easy:** the assertion always passes regardless of skill quality.
- **Too hard:** it always fails even when the output is good.
- **Unverifiable:** it can't be checked from the output alone.

Ingrid's three checks match these cases one for one. She notes them as she grades and fixes them in `evals/evals.json` for the next iteration, the next full pass through the eval loop.